"We can already call the model, so what is left to do?" A finance officer at a public health agency asks this while reviewing a plan to give staff an AI assistant. The plan lists further setup work, and she wants to know whether it is expected.

According to the agenda of Anthropic's webinar "Best Practices for Government: Expanding Claude Across Your Department", scheduled for January 20, 2027, a department rolling out Claude needs more than model access. Under the heading "What you need beyond model access", the agenda named four things to set up:

- a gateway
- cost tracking
- managed settings
- device rollout

The webinar was to cover how to set up each one. The officer can compare the agency's plan with these four items, since by Anthropic's agenda access to Claude through a cloud provider is only part of what a departmental rollout requires.